**Briefing: Anthropic's Priority Tier contact-sales page**

Priority Tier is an Anthropic offering aimed at production workloads. Anthropic presents it on a contact-sales page at claude.com/contact-sales/priority-tier, under the invitation "Meet with our AI experts".

*What Anthropic says the tier delivers.* According to the page, Priority Tier provides "prioritized computational resources for your production workloads." The resource being prioritized is compute, and the work it is meant to serve is what a customer runs in production.

*What Anthropic says its experts will help with.* The page lists three forms of help, each of them Anthropic's own claim:

1. **Cost.** The experts will help customers optimize costs.
2. **Capacity.** They will help customers eliminate capacity concerns.
3. **Availability.** They will help customers achieve more predictable availability during high-demand periods.

*How the availability claim is worded.* The third item carries two qualifiers. Anthropic's phrase is "more predictable availability", which is a comparative, and it is tied to a particular condition, namely periods when demand is high. An accurate summary of Priority Tier keeps both the comparative and the condition, and attributes all three aims to Anthropic.